Yusuf has built a small local MCP server that lets Claude work with the notes app on his own computer. Friends keep asking for it, and he'd like people to find it while browsing inside the Claude app. His teammate Greta has made a remote connector and wants it listed too.

They need different routes. A local MCP server for Claude Desktop is a desktop extension, an installable package that connects Claude to desktop apps and data. To list a desktop extension in the directory, a developer submits it through the desktop extension submission form, so that form is where Yusuf goes.

Greta's project isn't a desktop extension. Plugins and remote connectors are submitted through the developer portal instead. The help article "Submitting your plugin" explains what each route accepts.